**Q: Between `claude-sonnet-5-5` and `claude-haiku-4-5-20251001`, which one gets me a non-beta version of outcomes?**

Neither one. Both models are supported for outcomes in Claude Managed Agents, and on both the feature is in beta. Outcomes, where a session works toward a defined result and a grader scores each iteration against a rubric, have beta status on every model. No supported model offers a generally available variant, so swapping `claude-sonnet-5-5` for `claude-haiku-4-5-20251001`, or for `claude-opus-4-8`, changes the model but leaves the status as it was. Pick the model on other grounds, and plan for the required beta header `managed-agents-2026-04-01` whichever you choose.